`max_tokens` includes thinking tokens when thinking is used on the Claude API: they are a subset of that parameter's value, not an amount added on top of it. The same tokens are counted in three other places. They count toward the context window limit, like all other input and output tokens. They are billed as output tokens. They also count toward rate limits.